Adding a flow requires an agent to add it to and a reference to copy it from. The agent is found through its skills directory, backend and config. The reference is `anthropics/commerce-agents`, read from the current repo, from a local clone or from a freshly made one. Without an agent, Claude is instructed to go no further and to point the user to `/scaffold-commerce-agent`. These checks open the first step of `/add-commerce-flow` in the commerce-builder plugin for Claude Code.